# The anatomy of a Claude Cowork plugin

Anthropic's create-cowork-plugin skill defines a plugin as a self-contained directory that extends Claude's capabilities with skills, agents, hooks and MCP server integrations. The standard layout has five parts. The manifest sits at `.claude-plugin/plugin.json`. A `skills/` directory holds one subdirectory per skill, each with a `SKILL.md` file and a `references/` folder. Subagent definitions are `.md` files in `agents/`, MCP server definitions go in `.mcp.json`, and `README.md` documents the plugin.

Four rules govern this structure. The manifest `.claude-plugin/plugin.json` is always required. Component directories such as `skills/` and `agents/` belong at the plugin root, not inside `.claude-plugin/`. A directory is created only when the plugin actually uses that component, so a plugin without subagents has no `agents/` directory. Finally, all directory and file names use kebab-case, meaning lowercase words joined by hyphens.

Components come in two file formats. Markdown with YAML frontmatter is used for skills at `skills/*/SKILL.md`, agents at `agents/*.md` and legacy commands at `commands/*.md`. JSON is used for MCP servers in `.mcp.json` and for hooks in `hooks/hooks.json`. The skill keeps the detailed schema for each component type in its own `references/component-schemas.md` file.

Older plugins may contain a `commands/` directory of single-file `.md` slash commands. That format still works, but new plugins should use `skills/*/SKILL.md` instead. The skill gives two reasons: the Cowork UI presents both as a single "Skills" concept, and the skills format supports progressive disclosure via `references/`.